During a review of a crop-insurance claims tool, a teammate notices that the agent server reads its token-signing private key from a `.pem` file on disk. The team already runs a secret manager and a cloud key service, and would prefer to use one of them.

Self-hosted Claude Managed Agents supports that for agent identity, the feature in which the server signs short-lived tokens that name each agent. The basic setup uses `key_file: /run/cma-server/agent-identity/signing-key.pem`. Two other settings keep the private key out of files:

- `key_secret` uses the team's secret manager. The secret managers that the server works with are AWS Secrets Manager, Google Cloud Secret Manager, HashiCorp Vault, and Azure Key Vault.
- `kms_key` uses AWS KMS or Google Cloud KMS.

The configuration reference for self-hosted Claude Managed Agents describes both settings.